**If something slips today, will tomorrow's Claude Cowork briefing know about it, or do I have to explain it all again?**

In the "Daily bookends" workflow, it carries over without you repeating it. The evening wrap records what got done, what slipped and what tomorrow opens with, and that wrap feeds the next morning's briefing, so carry-over items don't get dropped. The mechanism is the Daily working folder: briefings and wraps are saved there as dated `YYYY-MM-DD.md` files, and each run reads yesterday's file. Prior runs supply the context, which compounds day by day with no re-explaining on your part.